Netlify Enterprise, as presented on the Claude Marketplace, is aimed at teams that use Claude to build what they need and then deploy the results to Netlify. The range of projects named runs from internal team tools to customer apps. Netlify is described in the listing as "a flexible platform you can oversee", one where teams can build, iterate on and deploy apps and move from prototype to production in one place.